Sofia noticed that trial completions looked low on Tuesday and is about to ask Claude to explain that one number. The risk is that the real change happened at an earlier step she never looked at.

In Claude Cowork, the better opening for a metrics prompt is "find the anomaly". Those words let Claude scan the whole funnel for the step that actually moved, instead of anchoring on the metric she happened to notice first. With her funnel export in the folder she has pointed Claude at, Sofia begins:

```
Find the anomaly in this week's activation funnel.
```

She then continues with the rest of the request: segmenting until the driver is isolated, checking it against what shipped in the same window, and writing the narrative of what happened and why.